A managed Bundle, a channel nobody set up and a Grid workspace nobody set up have one thing in common: none of them shows up when an administrator lists objects to audit Claude in Slack. Here "managed" means that Claude Tag manages the Bundle (a named set of access), as with one it creates for a channel, and "Grid" means Slack Enterprise Grid. These are the three omissions in the lists of the beta Claude Tag API, which only Claude Enterprise organizations can use.